**I run a small shop, I'm not an accountant, and I use the "[Retiring] Intuit QuickBooks" connector in Claude. A friend told me I have to switch to Intuit Accountant Suite [Beta]. Is that right?**

No. Intuit Accountant Suite [Beta] is the replacement suggested for accountants. Since you aren't one, the connector to add is the one named Intuit QuickBooks. The listing for the retiring connector in the Claude marketplace gives the steps in order. First connect Intuit QuickBooks, or Intuit Accountant Suite [Beta] if you are an accountant. Then move your automations and skills over, and disconnect the retiring connector. Following those steps is how you keep using QuickBooks in Claude, because the "[Retiring] Intuit QuickBooks" connector stops working in January 2027.